`SDKControlInitializeResponse` is the type that `initializationResult()` returns in the TypeScript Agent SDK (`@anthropic-ai/claude-agent-sdk`). It holds a session's initialization data. Six fields are required: `commands`, `agents`, `output_style`, `available_output_styles`, `models` and `account`. The five fields marked with `?` below are optional.

```typescript
type SDKControlInitializeResponse = {
  commands: SlashCommand[];
  agents: AgentInfo[];
  output_style: string;
  available_output_styles: string[];
  models: ModelInfo[];
  account: AccountInfo;
  fast_mode_state?: "off" | "cooldown" | "on";
  fast_mode_disabled_reason?: FastModeDisabledReason;
  hooks_applied?: boolean;
  sdk_mcp_manifests_parked?: Record<
    string,
    | "parked"
    | "already_connected"
    | "protocol_version_mismatch"
    | "malformed"
    | "not_honoured"
  >;
  claude_code_version?: string;
};
```